**Schema validation in MCP form mode elicitation**

Form mode elicitation in the Model Context Protocol (MCP) lets a server ask the user for structured data, described by a JSON schema, through the client. Validation against that schema is recommended on both sides in version 2026-07-28. Clients SHOULD validate all responses against the schema the server provided. Servers SHOULD validate that the data they receive matches the schema they requested.